**I'm new to administering Claude Enterprise. How do I pick a number for how long conversations are kept?**

Start from a policy you already have instead of inventing a figure. The retention setting controls how long conversation content stays before deletion, and one value covers your entire organization. Find the data-governance policy your company applies to this class of content and choose the window against it. Bring in the person who owns that policy, and get the number approved before you enter it. For reference, the default keeps content indefinitely until you or your members delete it, the shortest custom window is 30 days, and the setting offers no zero-retention option.